**Long silence before the first streamed token with Claude's server tools**

A streamed Messages API request that uses server-side tools may send nothing for many minutes, because tools are running in the sandbox before any token is produced. The client has to wait through that opening gap. Since streaming applies the read limit to each event instead of the full response, only the wait for the first event is at stake. The Claude Cookbook agentic search harness (June 25, 2026) handles it in the `anthropic` Python SDK by giving `anthropic.Timeout` a 60-minute `read` value, alongside 20 retries:

```python
anthropic.Anthropic(
    max_retries=20,
    timeout=anthropic.Timeout(5.0, read=3600.0, write=600.0, pool=600.0),
)
```